**Can the Sight Reading plugin for Claude plan a lesson from a MusicXML score I attach?**

Yes. The plugin's `piano-lesson-plan` skill accepts an attached score in either MusicXML or PDF format. A score isn't the only starting point, though: the skill can also work from what you, as the teacher, say about the student and the problems they are having. From that input it plans a piano lesson and the week's practice for the student. It does this for any piece, so you can bring whatever repertoire the student is currently studying.